An orchestra's librarian tracks scores and parts through a private MCP (Model Context Protocol) server, and the developer helping her has set aside a week to rewrite its input definitions for Claude. The definitions are full of `title` and `additionalProperties`, which he expects to strip.

Little of that week is needed. When the server's tools are declared as custom tools on a Claude Managed Agents agent (beta), most schemas pass through unchanged. The `input_schema` field accepts keywords that MCP servers commonly emit, so this is fine:

```json
{
  "type": "object",
  "title": "FindParts",
  "properties": { "work": { "type": "string", "title": "Work" } },
  "additionalProperties": false
}
```

The SDK's MCP helpers, such as `async_mcp_tool()` in Python, keep the server's names and descriptions. Edits are still required for the exceptions, including `$ref` anywhere, top-level `oneOf`, `anyOf`, or `allOf`, empty descriptions, and invalid names.